**Q: I want several Claude agents researching parts of one question at the same time. What does the basic Python skeleton look like?**

Anthropic's January 23, 2026 article "Building multi-agent systems: When and how to use them" shows a three-step pattern. A lead agent breaks the query into facets, meaning independent parts of the question. One subagent then runs per facet, all concurrently through `asyncio.gather`. Finally the lead agent merges what comes back.

```python
async def research_topic(query: str) -> dict:
    # Lead agent breaks query into research facets
    facets = await lead_agent.decompose_query(query)

    # Spawn subagents to research each facet in parallel
    tasks = [
        research_subagent(facet) 
        for facet in facets
    ]
    results = await asyncio.gather(*tasks)

    # Lead agent synthesizes findings
    return await lead_agent.synthesize(results)
```

Here `lead_agent.decompose_query` does the splitting, `research_subagent` handles a single facet, and `lead_agent.synthesize` produces the combined result.